**Condensing ten turns and discarding the fifty before them**

A client talking to Claude Fable 5.1 through the Claude API has sixty turns stored. It writes a summary of the latest ten, throws away the first fifty, and sends the summary with the user's next message. No old thinking is replayed, so the preserved-thinking check has nothing to fail. If the client also resent any content older than the summary word for word, the scheme would stop qualifying. As described, it is simple compaction.